**Changing the sort and page size when listing Claude Academy enrollments**

With no parameters, the Admin API request `GET /v1/organizations/academy/enrollments` returns pages of 20 Claude Academy enrollments, sorted by `created_at` in descending order. For larger or smaller pages, anywhere between 1 and 1,000 enrollments, set `limit`. To put the oldest first, send `order=asc` in place of the default `desc`. To sort on the time of the last change rather than first enrollment, send `order_by=updated_at`.